**Modeling the CA rules of a Claude Enterprise MCP tunnel as a small Python check**

The certificate authority (CA) requirements for an MCP tunnel in Claude Enterprise have shared rows and rows tied to one certificate option. The plain Python function below shows that split for some of the rows. It calls no Claude API, and its dictionary keys are names chosen for this example.

```python
CURVES = {"P-256", "P-384", "P-521"}

def ca_problems(ca, option):
    problems = []
    if ca["certificates_in_file"] != 1 or not ca["pem"]:
        problems.append("need one PEM-encoded certificate")
    if ca["size_kb"] > 8:
        problems.append("file is larger than 8 kB")
    if not (ca["private"] and ca["self_signed_root"] and ca["dedicated"]):
        problems.append("need a private, self-signed root dedicated to the tunnel")
    if not ca["within_validity_period"]:
        problems.append("outside validity period")
    if not ca["sha256_or_stronger"]:
        problems.append("signature weaker than SHA-256")
    if ca["key_type"] == "ECDSA" and ca["curve"] not in CURVES:
        problems.append("curve not accepted")
    if option == "Your own CA":
        if ca["key_type"] != "ECDSA" or ca["passphrase"]:
            problems.append("need ECDSA with no passphrase")
        if ca["days_left"] <= 90:
            problems.append("need more than 90 days left")
    return problems
```

The first six tests run under either option. The final block runs only for **Your own CA**, which demands an ECDSA key without a passphrase and over 90 days of remaining validity. The comparison is `<=` because 90 days is not enough.

The function is partial. It omits the extension rules and the key row for **Your own server certificate**. It also skips the server certificate requirements, a second set that applies only when you issue that certificate. The validity and SHA-256 tests appear in that set too.

Three named curves pass, but a new CA should use ECDSA P-384, which suits both options.